**Reconstructing a Datadog trace from its spans**

To rebuild a trace through the Datadog API, search spans for its ID and order what comes back by `timestamp`. The query term is:

```
trace_id:<id>
```

Anyone who knows Datadog log queries can write other span filters the same way, for instance `service:web resource_name:"GET /users" @http.status_code:>=500`. According to the datadog-api skill in Anthropic's claude-tag-plugins repository, this works because span query syntax mirrors log query syntax.